**I figured one big shared memory store for all my users and projects would be simplest. Is there a reason to split it up?**

There is: capacity is counted per store. In Claude Managed Agents, each memory store (a beta feature for carrying information across sessions) has its own limit of 10,000 memories. A single general-purpose store makes every user and project draw on the same allowance, and when it's reached, writes to new memories fail.

Smaller, purpose-built stores are the recommended layout. For example, keep one store for each user, one for shared domain knowledge, and one for project-specific context. Each gets a separate 10,000-memory limit, so the chance that any one of them fills up drops.